After three discovery calls with a logistics client, Tunde, a freelance consultant, has to write a recommendations memo. He remembers the gist but is unsure who agreed to do what, or exactly how the operations lead described the warehouse bottleneck.

The Fathom plugin for Claude is aimed at this kind of work. According to its listing in the Claude marketplace, it provides access to a user's meeting summaries, transcripts and action items. The stated purpose is to let the user "ask questions and build deliverables grounded in what was actually said on your calls." With the plugin added, Tunde can ask Claude about the action items from those calls, check the operations lead's wording against the transcript, and have the memo built on that record instead of his memory.